**memoryStores.list versus memoryStores.get**

*I'm labeling API calls with their IAM permissions for Claude Models on Google Cloud (Anthropic managed). Enumerating the memories in a store goes under `memoryStores.list`, correct?*

No, it goes under `memoryStores.get`. The list permission authorizes exactly one route, the one that lists the stores themselves:

```text
GET /v1/memory_stores                                     memoryStores.list
GET /v1/memory_stores/{memory_store_id}/memories          memoryStores.get
GET /v1/memory_stores/{memory_store_id}/memory_versions   memoryStores.get
```

Reading a store, its memories or its version history all falls to `memoryStores.get`. With predefined roles the distinction doesn't change who has access, because `roles/claude.admin`, `roles/claude.user` and `roles/claude.viewer` each include both permissions. A Claude Viewer can therefore read memories and their version history.